One subagent waits for a custom tool result while another has paused on the spend cap; a multiagent Claude Managed Agents session in this state shows the tool ask, not the pause. Both threads draw on a single budget with no individual caps, each is priced at the model serving it, and each pauses on its own. The client replies normally with `user.custom_tool_result`, a settle event (one that resolves in-progress work) that the cap lets through. At the session level, `requires_action` takes precedence over `budget_reached`.